Two cleanup tickets reach the developer of a restaurant menu-writing agent. One asks to drop the summer-menu ability entirely. The other asks to remove a single draft revision of the wine-pairing ability and nothing more. A single "remove" function cannot serve both.

The Claude Skills API separates these cases by path, since skills and their versions are distinct levels:

```http
DELETE /v1/skills/{skill_id}
DELETE /v1/skills/{skill_id}/versions/{version}
```

DeleteSkill, the first line, deletes a skill and suits the summer-menu ticket. DeleteVersion, the second, deletes one version and suits the wine-pairing draft. To find the right `{version}` value beforehand, call ListVersions with `GET /v1/skills/{skill_id}/versions`. The requests need `anthropic-version` and an API key, but no beta header, as the Skills API is out of beta.